**Exercise: which cause goes first?**

A support bot uses the Claude API with Claude Haiku 5.5, which has preserved thinking: a `thinking` block is valid only while the system prompt, tools and messages before it are unchanged. The team ran its replay probe, a script that resends test conversations, with `drop_block` behavior so that invalid blocks are dropped and the request doesn't fail. The probe's per-conversation summary supplies two things: the pattern diagnosed at the first break, and `distinct_dropped_blocks`. The figures below are illustrative.

| Conversation | First-break pattern | First-break turn | `distinct_dropped_blocks` |
|---|---|---|---|
| A | Re-rendered system prompt | 2 | 24 |
| B | Re-rendered system prompt | 2 | 19 |
| C | Old tool results trimmed | 28 | 4 |
| D | Old tool results trimmed | 31 | 3 |
| E | Old tool results trimmed | 30 | 5 |

**Question.** Trimming appears in three conversations and re-rendering in two. Which is fixed first, and how is the work packaged?

**Answer.** Causes are ranked by turns of reasoning lost. For each cause, add up `distinct_dropped_blocks` across the conversations whose first-break diagnosis carried that pattern. Re-rendering totals 43 and trimming totals 12, so re-rendering leads despite touching fewer conversations. The gap comes from timing, since an early break costs a conversation more blocks than a late one. The same logic puts a cause that breaks every conversation at turn 2 ahead of one that breaks a tenth of them at turn 30.

The two fixes ship as two diffs, so either can be reverted alone and any measured change belongs to one of them. For the first diff, run `prefix_diff.py` on the pair of requests where conversation A first broke. The fix is correct when its own line, for instance `system[0] changed at char 78`, is no longer printed.